**Agents on older models save without trouble, but the newest one gets `model is not supported`. Where should I look first on a self-hosted Claude Managed Agents server?**

Start by asking whether the server can read the provider's model list. Under `anthropic` and `bedrock`, that list is how it finds a model newer than its release. What to inspect depends on `inference.provider`:

- **`bedrock` (Amazon Bedrock):** Check the list permissions and the `inference.list_models` setting.
- **`anthropic` (the Claude API):** See whether `ANTHROPIC_BASE_URL` names a gateway, because that gateway might not serve the list.

To use the model without the list, add a model entry and set its `effort_default`. An unreadable list isn't the only cause: Amazon Bedrock can also list the model under another ID. Restart your servers after changing a setting.